**Claude called `wait` and nothing else. What am I supposed to send back?**

*I'm new to async tools. My slow job is still going in the background, so I have nothing to report yet.*

Send nothing for now. In an async tool loop on the Claude Messages API, a response that calls only the `wait` tool while another call is running should be held, which means that you leave the wait call unanswered for a while.

The hold ends when a running call finishes or when the time limit passes. At that point, answer the wait call with a `tool_result`. Put the late results, meaning the final results of background calls that have finished, in the same `user` message as that answer.